**Decision Guide: Choosing the Form of a Deny Entry in srt**

A deny entry in Anthropic Sandbox Runtime (srt) can be a glob, a folder name or a literal-marked object. These questions decide which to write.

**Does the glob end in a separator?** Remove it. The separator becomes part of the compiled pattern, which then can match no path. `denyRead`, `denyWrite` and a `mode: "deny"` credential file reject such an entry at config validation. Write `/data/*`, or add a `**` segment to match at any depth.

**Is the target a folder such as `build*`, `notes (draft?)` or `[user-id]`?** Leave off a trailing `/**`, as the srt README advises. A `*` or `?`, a `[` or `]` without its partner, and brackets that spell no set all match themselves, so the pattern reading finds the folder too. A deny ending in `/**` is then applied as a pattern. On Linux every entry beneath the directory keeps its own mask, and an `allowRead` beneath it opens only what is created later.

**Should the entry mean one exact path, even one that is not there yet?** Mark it: `{ "path": "/work/*.env", "literal": true }`. It is never a pattern, so it can deny a missing file in a missing folder. Linux has an exception: a `denyRead` for a path absent when the command is wrapped hides nothing in that command, marked or not.

**Is the name a symbolic link, or under an unsearchable directory?** An unmarked deny with glob characters is also applied as the path it spells when that path exists, and a link of that name or a path that cannot be looked at counts as existing. Beneath an unsearchable directory, `/locked/*.pem` is therefore denied as a path as well. Allows are stricter: a symbolic link in any component, from the first with such a character on, leaves the entry a pattern only.